**Q: When does `rfq-to-quote` in Claude for Manufacturing give up on a prior part's model?**

A path B line (adapted from a prior model) falls back to C2, built from the drawing in a fresh new document, for five reasons: the prior model is not on file, cannot be found or cannot be opened; it has unresolved unsaved changes; a drawing change is not a driving parameter; regeneration failed; or the read-back does not match the drawing. The geometry estimate is then emitted as:

```
geometry_path: C2
origin: built_from_drawing
base_model_ref: null
```

The fallback and its reason go first in `questions_for_estimator` so they are seen at Gate 3. Having no Fusion at all is not a path B fallback; it leads to a hand-entered feature list from the drawing, or no design step.